**`includeHookEvents` (TypeScript Agent SDK)**

`includeHookEvents` is a boolean in the `Options` object passed to `query()` in the TypeScript Agent SDK, and it defaults to `false`. Setting it to `true` puts hook lifecycle events into the message stream under three message types: `SDKHookStartedMessage`, `SDKHookProgressMessage`, and `SDKHookResponseMessage`. Two kinds of hooks are exempt from the switch: lifecycle events for `SessionStart` and `Setup` hooks arrive in the stream whether or not the option is on.

```typescript
import { query } from "@anthropic-ai/claude-agent-sdk";

for await (const message of query({
  prompt: "Hello",
  options: { includeHookEvents: true },
})) {
  console.log(message);
}
```